# Worked Example: Filling a PDF Form with Plan-Validate-Execute

Plan-validate-execute is the Agent Skill pattern meant for batch or destructive operations. The agent produces an intermediate plan in a structured format, validates it against a source of truth, and only then carries it out. This example follows a skill that fills PDF forms.

**Extract the fields.** The agent runs the analyzer, which yields `form_fields.json`. That file lists every field name, its type and whether it is required, and it serves as the authoritative description of the form.

```bash
python scripts/analyze_form.py input.pdf
```

**Write the plan.** Next the agent creates `field_values.json`, mapping each field name to its intended value. Nothing has been filled in yet.

**Validate.** This third step is the key ingredient of the pattern.

```bash
python scripts/validate_fields.py form_fields.json field_values.json
```

The script confirms three things: every field name exists in the form, types are compatible, and required fields aren't missing. Suppose the plan uses a field name that the form lacks. The validator reports:

```text
Field 'signature_date' not found — available fields: customer_name, order_total, signature_date_signed
```

An error like this gives the agent enough information to self-correct. It names the bad field and lists the real ones, among them `signature_date_signed`.

**Revise and re-validate.** Because validation failed, the agent edits `field_values.json`, replacing `signature_date` with `signature_date_signed`, and runs the validation command again.

**Execute.** With a plan that passes, the agent fills the form and writes `output.pdf`:

```bash
python scripts/fill_form.py input.pdf field_values.json output.pdf
```